**What a `fallback_message` entry proves, and what it does not**

`fallback_message` is a type of entry in the `usage.iterations` array of a Claude Messages API response under the refusal-fallbacks beta. It is the served-by signal, and it covers sticky turns, which contain no `fallback` content block. On its own it does not prove success, since the fallback model can refuse too. Pair it with `stop_reason`: a final `"refusal"` means that every model in the chain refused.

```bash
if [ "$(echo "$response" | jq -r '.stop_reason')" != "refusal" ] && \
   echo "$response" | jq -e '[.usage.iterations[]? | select(.type == "fallback_message")] | length > 0' > /dev/null; then
  echo "fallback model served this turn"
fi
```